**Q: Bash tool vs. code execution tool on the Claude API. They both run commands, so aren't they basically the same thing?**

They overlap in purpose, but they differ in who does the running. The bash tool is client-side. Claude emits shell commands, and your harness (the code that receives Claude's tool calls) executes them. The code execution tool is server-side. Code runs inside a container that Anthropic hosts, and no execution takes place on the client.

Choose according to where you want the work to happen. Use the bash tool if your own harness should run the commands, and use code execution if you want them run in Anthropic's container.